# From Handwritten Mathematics to LaTeX with Claude

LaTeX is the markup language that mathematics instructors use to typeset equations, and producing it by hand means writing commands for the formulas and the boxes around them. The Claude Academy use case "Create custom course materials" shows educators how to skip that step: in the Claude app, handwritten equations and notes become formatted LaTeX documents with no manual typesetting.

Two abilities make this work. Claude can process visual content, so a photo of a page of notes is usable input. Claude can also translate the mathematical notation that it sees into proper LaTeX syntax. The instructor's time then goes to refining pedagogy, meaning how the material teaches, instead of to typesetting commands and box formatting.

What comes back is a complete LaTeX document, ready to print as a PDF. It has professional formatting, colored boxes, formulas and typography in a state that students can use.

In the use case's example, a math professor's integration notes became a calculus textbook chapter on Integration Techniques, and Claude delivered two files:

| File | Contents |
|---|---|
| `calculus-integration-chapter.tex` | The LaTeX source, with packages configured for colored boxes, professional fonts and mathematical notation |
| `calculus-integration-chapter.pdf` | The compiled result, 6 pages long, with all visual elements rendered |

The two files serve different purposes. The PDF shows the final formatted chapter. The `.tex` file remains open to change, since the professor can edit it directly or reuse it as a template for additional chapters.